A senior associate is tired of drafts that say "the witness admitted this" with no way to find the passage. In civil mode, the mapping step of the claim-chart skill, from the litigation-legal plugin in Anthropic's claude-for-legal GitHub repository, requires a pin cite, an exact location, for the evidence supporting each element. Its formats include:

```
[Doe Dep. 42:15–43:7]
[Smith Decl. ¶ 12]
[DEF00012345 at 3]
[Def.'s Resp. to RFA No. 5]
[Trial Ex. 14 at 2]
[Jones Expert Rep. at 18]
[Pl.'s Resp. to Interrog. No. 8]
```

These cover depositions by page and line, declarations, produced documents, admissions, exhibits, expert reports and discovery responses. Purely legal elements cite a statute or case. Testimonial or documentary evidence gets a verbatim quote, with no paraphrase. Each row also cites contradicting evidence, which the skill calls the row's vulnerability.